When a technical writer named Claire opens Claude Code, a dialog asks whether she wants to switch display modes. She has seen it twice without answering and wonders how long it will keep appearing.

Claude Code may open this dialog for someone who starts in the classic renderer and hasn't saved a `tui` setting. It offers fullscreen rendering, a research preview that removes flicker and adds mouse support.

If Claire accepts, Claude Code relaunches the way `/tui fullscreen` does, carrying the same session state, and saves the setting once the relaunched session has started successfully. If she chooses **Not now**, Claude Code doesn't offer again on that machine. If she keeps ignoring it, the offer ends after the dialog has been shown on three launches, answered or not, so she has one showing left.